**Q: The `environment:` list under `setup` in the MCP tunnel compose file has names but no values. Did something get cut off? (Claude Platform, programmatic access.)**

Nothing is missing. The `setup` service for MCP tunnels (research preview) passes five variables through from the shell where you export them:

```yaml
environment:
  - TUNNEL_ID
  - ANTHROPIC_FEDERATION_RULE_ID
  - ANTHROPIC_ORGANIZATION_ID
  - ANTHROPIC_WORKSPACE_ID
  - ANTHROPIC_IDENTITY_TOKEN
```

`ANTHROPIC_FEDERATION_RULE_ID` takes the Workload Identity Federation rule ID (`fdrl_...`), `ANTHROPIC_ORGANIZATION_ID` your organization ID, and `ANTHROPIC_IDENTITY_TOKEN` an OIDC JWT from the host's identity provider. Set `TUNNEL_ID` only to attach to an existing tunnel; left unset, setup creates one. Set `ANTHROPIC_WORKSPACE_ID` when the rule is scoped to a workspace other than the organization's default.